`ShareEventListener` is the example class that the Zoom plugin's Windows Meeting SDK guide, in anthropics/knowledge-work-plugins, uses for screen share detection. It inherits the event interface `IMeetingShareCtrlEvent` and overrides the callback `onSharingStatus`. A status of `Sharing_Self_Send_Begin` produces a log line saying the user started sharing, while `Sharing_Self_Send_End` produces one saying the user stopped.

```cpp
class ShareEventListener : public IMeetingShareCtrlEvent {
    void onSharingStatus(SharingStatus status, unsigned int userId) override {
        if (status == Sharing_Self_Send_Begin) {
            std::cout << "[SHARE] User " << userId << " started sharing" << std::endl;
        } else if (status == Sharing_Self_Send_End) {
            std::cout << "[SHARE] User " << userId << " stopped sharing" << std::endl;
        }
    }
};
```